When a voice-ordering pilot for a pizza franchise ends, its developer writes a Python teardown routine for everything the pilot left in the company's Anthropic organization. His draft calls `.delete` on every kind of object, and most of those accessors have no such method listed.

The Claude Platform Admin API uses three removal verbs, depending on the resource under `client.beta.organization`:

| Verb | Accessors |
| --- | --- |
| `remove` | `.users` (organization members), `.workspaces.members` (workspace members) |
| `delete` | `.invites` |
| `archive` | `.workspaces`, `.service_accounts`, `.federation.issuers`, `.federation.rules` |

The `ant` CLI uses the same verbs, as in `ant beta:organization:invites delete` and `ant beta:organization:workspaces archive`. His routine needs a verb per resource type. It also needs the right credential: service accounts, federation issuers and federation rules reject API keys, so archiving them requires an `org:admin` OAuth token.